Claude Sonnet 4.6 (`claude-sonnet-4-6`) belongs to the models that need thinking switched on explicitly in Claude's OpenAI SDK compatibility layer, a group covering everything except Claude 5 and later models and Claude Mythos Preview. Since the OpenAI SDK defines no `thinking` parameter, Python code passes the setting as an extra request body field through `extra_body`:

```python
import os

from openai import OpenAI

client = OpenAI(
    api_key=os.environ.get("ANTHROPIC_API_KEY"),
    base_url="https://api.anthropic.com/v1/",
)

response = client.chat.completions.create(
    model="claude-sonnet-4-6",
    messages=[{"role": "user", "content": "Who are you?"}],
    extra_body={"thinking": {"type": "enabled", "budget_tokens": 2000}},
)
```